A developer building a spreadsheet-cleanup service wants Claude to run shell commands, rewrite customers' CSV files and execute scripts. Her first sketch has her own server running the reasoning loop and starting a sandbox for each job.

Claude Managed Agents, a beta feature of Claude Platform, covers both jobs and keeps them in separate places. The agent loop runs on Anthropic's orchestration layer. For every session, meaning one run of the agent, Managed Agents provisions a container as the agent's workspace. The agent's tools execute in that container: bash commands, file operations and code.

For the cleanup service, she creates the agent once with `POST /v1/agents` and starts a session per job with `POST /v1/sessions`. Each job gets its own container, where the file edits and scripts run. Raw HTTP calls carry the header `anthropic-beta: managed-agents-2026-04-01`, which the SDK sets automatically.